**Top-level fields of the `FederationRule` response**

The `FederationRule` object in the example 200 response of the Claude API's Update Federation Rule endpoint (`POST /v1/organizations/federation_rules/{federation_rule_id}`) has twenty top-level fields. They are `id`, `applies_to_all_workspaces`, `archived_at`, `archived_by_actor_id`, `attributes`, `created_at`, `created_by_actor_id`, `description`, `issuer_id`, `issuer_name`, `match`, `name`, `oauth_scope`, `target`, `token_lifetime_seconds`, `type`, `updated_at`, `updated_by_actor_id`, `workspace_id` and `workspace_ids`. Although `attributes` appears in the response, setting it is not yet supported, and an update with any non-empty value is rejected with 400.